**Q: Claude Agent SDK cookbook: where does the API key come from, and where does it go?**

The Claude Agent SDK recipes in Anthropic's claude-cookbooks repository need a Claude API key, which comes from platform.claude.com. Visit that site, sign up or log in to your account, and click "Get API keys". Copy the key, then paste it into your `.env` file after the variable name:

```
ANTHROPIC_API_KEY=
```

This is step 4 of the setup, after installing the tools, cloning the project and registering the Jupyter kernel. The same `.env` file also takes a `GITHUB_TOKEN` if you plan to work through recipe 02, the Observability Agent.